A Claude user on a Team or Enterprise plan who looks for Browse Anthropic sources will not find it, because on those plans an admin adds Anthropic's finance plugin collection for the entire organization under Organization settings > Plugins & skills. Where the option is shown, users add the collection themselves: Customize > Plugins > Add > Add marketplace, then Browse Anthropic sources, then Add beside the collection's entry, then Done. In both routes, the marketplace to add is named Financial Services.